Should a given job go into a chat with Claude, or be handed to Cowork, the form of Claude that Anthropic says returns a finished output? Nonprofit staff weighing that choice may also want to know which types of their work fit Cowork. Anthropic takes up both questions in a one-hour, on-demand session titled "Cowork for Nonprofits."